Docker Compose cleanup for an old Claude Enterprise MCP tunnel marked "This is a beta tunnel" happens in two phases, on either side of archiving. Before archiving, change into the old install's directory and stop it:

```bash
docker compose down
```

Then take its renewal job off the host's schedule. After the tunnel has been archived, delete the old install's `data/` directory, and refer to it by its full path.